Sharing one constants file between stream code and webhook code leads to branches that never run in a Claude Managed Agents application. A webhook handler that tests for `span.outcome_evaluation_end` will not match when the grader finishes an iteration, because that string belongs to the SSE (server-sent events) stream and the webhook arrives as `session.outcome_evaluation_ended`. The idle pair differs by a single letter: the stream says `session.status_idle`, the webhook says `session.status_idled`. Keep two sets of constants, since webhook `data.type` values are a namespace of their own.